**Q: A teammate mentioned Claude Tag in Slack. I assumed it sends private replies and that each person picks the tools it uses. Is that how it works?**

Neither assumption matches Anthropic's description. With Claude Tag, which is in beta, you tag @Claude in any Slack thread and it picks up your team's context. Everyone sees the answer, and admins decide which tools it can reach. For advisory teams, Anthropic suggests asking it to pull details before a review, turn a thread into follow-up tasks, or flag what needs an advisor's call in a channel.